# Two provider reviews compared: Auto mode and Manual mode in Claude Desktop on 3P

Claude Desktop on 3P with Google Cloud's Agent Platform asks the provider to review Claude's work in two situations, and they are easy to confuse.

**The Auto mode review** is a safety check on Claude's actions that blocks the ones judged risky. Sessions ask the model provider to perform it. An administrator can remove Auto mode by turning off **Allow Auto mode** (`autoModeEnabled`). The variable `CLAUDE_CODE_AUTO_MODE_SERVER` is not a lasting substitute: once Claude Code's built-in safety check ends on February 16, 2027, sessions request the provider's review even with the variable at `0`. Anyone who depends on it to keep Code sessions from sending session details to the provider should turn off **Allow Auto mode** before that date.

**The Manual mode review** exists in version 19.39161.1 or later and applies to sessions in the Claude tab, including scheduled task runs and chats with advanced file analysis on. It covers shell commands and the sub-agents that Claude starts. Setting `autoModeEnabled` to `false` doesn't stop it, and neither does any other Claude Desktop setting. Its outcomes for a shell command are these:

- **Flagged:** the command is not run, and the user is not asked.
- **No verdict:** `builtinToolPolicy` determines the result. The default lets the command run, although Claude can refuse it if the content of the request, such as excessive length, prevented the review. With `Bash` set to `"ask"`, Claude asks the user first.

**What they share** is the information sent. Each Auto mode request that asks for the review, and each request of a Manual mode session in the Claude tab, describes the session to the provider with details such as folder paths and a user name.